**Q: I'm new to sales and using the Common Room plugin with Claude. How urgent is trial activity supposed to be, and should support tickets worry me?**

The signals guide in the plugin's account-research skill treats trial activity as pressing at both ends. A trial that has just started means the account is actively evaluating, so the guide calls it time-sensitive and says to prioritize it. A trial close to expiry means a decision point is approaching, and the guidance there is "immediate action". Support tickets get a more measured reading: opened tickets indicate potential friction, and the recommended step is to check for patterns. All three belong to the guide's product signals, its 1st-party category.